**Does my Claude Code permission mode limit what a mod can approve? I run on an API key with no admin config.**

It depends on the mode. Your setup has no managed settings, no `managed-mcp.json` file, and no Team or Enterprise `/login` as the session's credential. There, a mod that handles `tool.check` behaves differently in each of three modes:

- **Auto mode**, where a classifier reviews actions in your place: a call the mod approves can run with no classifier check.
- **`dontAsk` mode**: the mod can approve a call when the mode is the only thing that would deny it.
- **Plan mode**: the mod can't approve any call that isn't read-only. File edits and shell commands that write are examples.